**Claude Managed Agents on Amazon Bedrock from Java**

Java developers who want to use Claude Managed Agents on Amazon Bedrock need the Anthropic Java SDK release of 2026-12-01 or a later one. That release also improved client performance by deriving each output or tool class's JSON schema a single time, and it introduced an error code named `storage_not_ready`. Its version number is 3.16.0.